Ingrid's energy company uses Claude on Google Cloud's Agent Platform in several regions. She is new to the cloud team and wants one view of which keys and buckets her project has set up, and how each region stands.

The Claude API's beta Organization endpoints provide that view through Get Google-Managed Project Data Controls:

```
GET /v1/organizations/providers/google/projects/{project_number}/data_controls
```

The path identifies the Google Cloud project by its `project_number`. The call gets that project's encryption keys and storage buckets for Claude on Google Cloud's Agent Platform, together with each region's status.

Ingrid puts her project's number into the path and reads the results region by region. Changes go through a different operation, Update Google-Managed Project Data Controls, a `POST` on the same path that turns a control on or off or changes the key or bucket set for a region.